**Full .NET snippet for Claude Opus 4.6 with US routing**

*Which `using` lines do I need, and how is a user message written?*

Import `Anthropic.Bedrock` for the client and `Anthropic.Models.Messages` for the request types. This C# code targets the US regional (CRIS) endpoint on Amazon Bedrock's `bedrock-runtime`:

```csharp
using Anthropic.Bedrock;
using Anthropic.Models.Messages;

AnthropicBedrockClient client = new(
    await AnthropicBedrockCredentialsHelper.FromEnv()
    ?? throw new InvalidOperationException("AWS credentials not configured.")
);

var response = await client.Messages.Create(new MessageCreateParams
{
    Model = "us.anthropic.claude-opus-4-6-v1",
    MaxTokens = 256,
    Messages = [new() { Role = Role.User, Content = "Hello, world" }],
});
```

Set `AWS_REGION` to a region that `us.` covers, such as `us-west-2`. Pin your current SDK version as well: the latest one sends API version `2026-10-21` by default, and models numbered 4.6 or lower can answer that with a 400 error on Bedrock.